Changing how memory stores sync on a self-hosted Claude Managed Agents (beta) worker calls for an SDK worker, written in Python, TypeScript, or Go, because those offer configurable sync. When the default sync settings are enough, the `ant` CLI worker also does the job, since it supports memory stores with those defaults.